nCino Mortgage Admin MCP, the Claude marketplace plugin for managing nCino Mortgage users and org structure, includes tools for partners alongside those for loan officers and team members. The four partner tools below appear in its listing, and their names use the verbs create, get, disable and enable:

```
ncino_mortgage_create_partner
ncino_mortgage_get_partner
ncino_mortgage_disable_partner
ncino_mortgage_enable_partner
```